Step 2 of the `international-expansion` skill, in the employment-legal plugin of Anthropic's claude-for-legal repository, deals with the choice between an employer of record (EOR) and a local legal entity. Its instruction to Claude is direct: "Do not make this decision." Claude is instead to work through the relevant factors against the intake answers and produce a structured framing document, precise enough that the CFO and tax counsel can decide.